Weeks of engineering become compounding overnight gains: that is the result claimed in the description of a Code with Claude session given by Replit's President & Head of AI, Michele Catasta. The description credits the result to an evaluation loop with both an offline and an online side. The product that this offline/online evaluation loop stands behind is Replit Agent.